**Q: After Claude answers my request, does it keep the processing it did on my prompt? No caching in use, Amazon Bedrock.**

It does not. Without prompt caching, Claude throws away all the computational work it did on your input as soon as it finishes the request and sends back the response. That discarded work includes tokenizing the prompt, creating embeddings for each token, and adding context based on surrounding text. If the same text shows up in your next request, Claude has nothing saved to draw on and processes it again. Prompt caching is the feature that changes this behavior: it stores the preprocessing work rather than discarding it.